Choosing what happens after a product launch review is left to the lawyer, while Claude's job is to lay out the options. To do that, Claude ends the review with a next-steps decision tree that follows `## Outputs` in the CLAUDE.md configuration file, tailoring each option to the findings and documents just produced. This closing step is required by the `launch-review` skill in the product-legal plugin of Anthropic's claude-for-legal GitHub repository.